It is Friday afternoon, and an administrator at a law firm needs staff on a specific stored build of the firm's Plugin. She has a terminal, the two IDs, and no time to write a program.

One request to the Update Plugin endpoint of the Claude Plugins API does it. `$PLUGIN_ID` holds the organization-owned Plugin's ID (prefixed `plugin_`), and `$ANTHROPIC_API_KEY` holds an Admin API key with the `write:plugins` scope:

```bash
curl https://api.anthropic.com/v1/organizations/plugins/$PLUGIN_ID \
    -H 'Content-Type: application/json' \
    -H 'anthropic-version: 2026-10-21' \
    -H "Authorization: Bearer $ANTHROPIC_API_KEY" \
    -d '{
          "served_version_id": "pluginver_01KaZmQpRsTuVwXyZ2b4c6d8"
        }'
```

`served_version_id` names the version that members will be served. The request also pins it: later uploads through the API no longer change what is served, and pinning cannot currently be undone. This works for Claude Enterprise organizations only, excluding those with HIPAA readiness enabled.